**Q: Argo CD owns our old "This is a beta tunnel" MCP tunnel install. Do I begin the teardown by deleting its Application?**

That's the final action, not the first. For a Claude Enterprise beta tunnel install that Argo CD manages, turn off automated sync before anything else. Next, scale the deployment down and wait for the gateway pods, leaving out the `helm uninstall` and the `&&` before it that a Helm install would use:

```bash
kubectl -n mcp-tunnel scale deployment/mcp-tunnel --replicas=0
kubectl -n mcp-tunnel wait --for=delete pod --timeout=330s \
  -l app.kubernetes.io/instance=mcp-tunnel,app.kubernetes.io/component=gateway
```

When the pods are gone, delete this install's Application. Use the old install's own name (`mcp-tunnel` by default), since a removal command that names `mcp-tunnel-3` acts on the new install.